A volunteer at a community repair café has a small handheld whose speaker seems dead, and she wants to know which of the setup tools checks hardware and what the others are for.

In the m5-onboard skill of the cwc-makers plugin (Anthropic's claude-plugins-official repository), the hardware check is `smoke_test.py`, covering I2C, LCD, speaker and buttons. The other scripts are `onboard.py`, the main orchestrator; `detect.py` for port discovery and chip ID; `fetch_firmware.py` for the M5Burner API and download; `flash.py`, the esptool wrapper; `install_apps.py`, which pushes apps onto the device; and `mpy_repl.py`, shared serial and REPL helpers for paste mode, hard reset and boot-log capture. Two references accompany them. `hardware_signatures.md` maps chip and I2C fingerprints to model and firmware, and `uiflow2_nvs.md` lists NVS keys with their types and failure modes.